**Our finance team pays vendors in euros against invoices. Which payment options does Claude Enterprise give us?**

That setup points to a sales-assisted Claude Enterprise plan, the kind arranged through Anthropic's Sales team. Sales-assisted plans support multiple currencies and accept credit card, ACH bank transfer or invoicing, so confirm your specific currency with Sales. One exception applies: a sales-assisted invoice of $50,000 or more can only be paid by bank transfer, either ACH or wire, so a card won't work at that size.

The self-serve Enterprise plan, bought online, is narrower. It takes credit card or ACH, charges in USD only, and doesn't list invoicing as a payment method.